**Two loading times for a Skill's contents**

Most of an Agent Skill reaches Claude late. The instructions in `SKILL.md` and the supporting files sit on the filesystem until they are needed, and Claude then accesses them with bash Read tools. A small part arrives early, placed in the system prompt at startup for every Skill. That early part comes from each Skill's YAML frontmatter and consists of the `name` and the `description`.